A restaurant shift scheduling tool already has an empty credential container for a manager named Alice. Her Slack token now needs to go inside it, and the developer is unsure where the container's ID belongs in the call.

That container is a vault in Claude Managed Agents: the store for credentials that an agent's MCP servers (tool servers) require. The Ruby SDK's beta method `client.beta.vaults.credentials.create` adds one. The vault ID comes first, as a positional argument, followed by the keywords `display_name:` and `auth:`.

```ruby
credential = client.beta.vaults.credentials.create(
  vault.id,
  display_name: "Alice's Slack",
  auth: {
    type: "mcp_oauth",
    mcp_server_url: "https://mcp.slack.com/mcp",
    access_token: "xoxp-...",
    expires_at: "2026-04-15T00:00:00Z",
    refresh: {
      token_endpoint: "https://slack.com/api/oauth.v2.access",
      client_id: "1234567890.0987654321",
      scope: "channels:read chat:write",
      refresh_token: "xoxe-1-...",
      token_endpoint_auth: {type: "client_secret_post", client_secret: "abc123..."}
    }
  }
)
```

The result has its own ID, `credential.id`, which a later rotation of the token needs.